A freelance assistant handles the online side of a vintage map shop for its owner. He works in Codex and has just installed a new add-on for Etsy search and listing tasks. Installation is finished, and he wonders whether anything else is required of him and where in the menus he would find it.

The add-on is MakeBox for Etsy, a plugin from the Claude plugin marketplace that offers Etsy SEO, listing creation, keyword research and shop management. One step follows installation: signing in to MakeBox, which is done once. In Codex the path runs in this order:

1. Open Settings.
2. Go to Plugins.
3. Go to MCPs.
4. Select makebox.
5. Choose Authenticate.

That path is the one given for Codex. The sign-in is to MakeBox, and it is separate from linking the Etsy shop, which happens in MakeBox and never through the plugin.